**Q: I'm thinking of disabling cloud sessions for Claude Code in one of our Claude Enterprise custom roles. Will that break anything else for those developers?**

Two other things go with it. The Claude Code cloud sessions capability lets members run Claude Code sessions in the cloud. When it's off, users also can't use Claude Code remote control, and they can't start fixes in Claude Security.

Remote control is the ability to control a Claude Code session running on your own computer from claude.ai/code or Claude Mobile. Claude Security is the capability for finding and fixing security vulnerabilities in code with Claude. If developers in that Claude Enterprise role depend on either workflow, leave Claude Code cloud sessions on for them.